**Choosing names in the Anthropic SDK for TypeScript**

When a contributor to `@anthropic-ai/sdk` names a factory for a versioned tool, the name ends in a date, which is how `betaAgentToolset20260401` is formed. Other identifiers borrow the API's vocabulary, for instance `input_schema`, `run` and `tool`. A collection of middleware keeps the singular word, so `middlewares` is not used, while `applyMiddleware` and the client option `middleware` show the accepted form. All three conventions come from the style notes of the repository's CLAUDE.md.